**Security wants evidence that nobody abused the publicly known sample key on our self-hosted Claude Managed Agents server. What should I collect?**

Start with the logs, and grab them before the restart that activates the new server API key, because that restart wipes them. On Kubernetes:

```bash
kubectl -n cma-server logs -l anthropic.com/role=server --prefix --tail=-1 > incident.log
```

On Docker Compose, from the running release's directory:

```bash
docker compose logs --no-color > incident.log
```

Beyond the logs, revoke every environment key that you don't recognize, and inspect your agents and vault credentials for changes. The documentation in the new release's archive lists further checks for a leaked key.